At a factory that photographs parts on its assembly line, a machine learning engineer juggles many chores in one week: organizing images, running models over them, scoring the predictions and spotting repeated shots. He wonders whether one Claude add-on covers all of this in plain sentences.

The FiftyOne plugin in the Claude plugin marketplace provides 13 specialized skills, and these skills connect to the FiftyOne MCP Server. Through them a user can manage datasets, run model inference, evaluate predictions, find duplicates, visualize embeddings and develop custom plugins, all through natural language. FiftyOne itself is the open-source platform by Voxel51. The engineer could type "Find and remove duplicate images in my dataset" on Monday and "Evaluate my model predictions against ground truth" on Friday, using the same plugin. Dataset operations depend on the server, `fiftyone-mcp`, being up.